Only one outbound path in a Claude Enterprise MCP tunnel deployment has no fixed port, and your route configuration is what determines it. That path is the runtime connection to your MCP servers, made by the component called `mcp-proxy`. For the remaining destinations the answer is always 443 TCP, whether the target is an Anthropic hostname, the registry (`us-docker.pkg.dev` or a mirror you operate), or the hosts that cosign contacts to verify before an install or upgrade.